**We changed our workspace's default inference geo last week. Do older Managed Agents agents still use the default from the day they were created?**

Not if they have no pin of their own. In Claude Managed Agents (beta), an agent fixes its geo only when `inference_geo` is set in its `model` object. When the field is unset, nothing is captured at creation time. Each model request follows the workspace's default inference geo as it stands at the moment that request is served, so your unpinned agents follow the new default for requests served after the change.

An agent that should hold one geo regardless of the workspace default needs an explicit pin of `"us"` or `"global"`, for example `{"id": "claude-opus-5-6", "inference_geo": "us"}`. Such a pin is checked against the workspace's `allowed_inference_geos` list.